A logistics team runs a Model Context Protocol (MCP) server over Streamable HTTP. Their clients keep a long-lived channel open with a GET request, and Amara wants to use it to ask the dispatcher to confirm a route whenever the server feels like it.

That channel is the GET-initiated standalone SSE stream, and SEP-2260 (an MCP proposal created 2026-02-16, status Final) narrowed what it carries. The earlier text allowed JSON-RPC requests and notifications. The changed text lets the server send notifications and pings there, and these SHOULD be unrelated to any client request running at the same time. Three requests MUST NOT be sent on standalone streams: `roots/list`, `sampling/createMessage` and `elicitation/create`. Amara's confirmation is an elicitation, a request for user input, so it belongs inside a client request such as `tools/call`. Later protocol changes appear in the current MCP specification.